A language-learning app has collected several ways of controlling how much Claude reasons. Its flashcard service switches reasoning off, and its essay grader hands the model a fixed token allowance for it. Both are headed for Claude Opus 5.6.

Thinking is always on in Claude Opus 5.6, so older thinking settings in Messages API requests need to change. What to edit depends on the model you are leaving:

| Starting model | Change |
|---|---|
| Claude Opus 5, 4.8, 4.7, 4.6, 4.5, 4.1, or Claude Sonnet 5 | Remove the `disabled` thinking type |
| Claude Sonnet 5.5 | Remove the `between_tools` thinking type |
| Claude Opus 4.6, 4.5, or 4.1 | Replace thinking budgets with an effort level |

The flashcard service, on Claude Sonnet 5, drops `disabled`. The grader, on Claude Opus 4.6, gives up its budget, which Claude Opus 5.6 rejects, and sets an effort level instead.